Marguerite manages a small landscaping company. Her monthly report needs a change, but she doesn't want the original version of its definition to vanish when it is updated.

Under the report-builder skill in Anthropic's small-business plugin, the earlier definition stays. The skill tells Claude to append a new entry to `saved_reports.md`, its file of saved report definitions, after each Step 7 of the skill's workflow, and never to overwrite an entry. When a report changes, Claude adds a dated revision line beneath the existing entry. In the file's template, those lines take this form:

```
Revisions:
  <YYYY-MM-DD> — <what changed and why>
```

Marguerite's entry thus keeps its original text, and each later change appears under it with a date and a reason.